# The Claude for Financial Advisors Contributor Agreement: Purpose and Basic Bargain

Claude for Financial Advisors is an Anthropic plugin that gives financial advisors ready-to-run workflows for Claude Cowork. Its GitHub repository, anthropics/claude-for-financial-advisors, contains a file named CLA.md. That file is an Individual Contributor License Agreement, version 2.2, and it identifies the project as owned and managed by Anthropic, PBC, which the text calls the "Company."

A Contributor License Agreement, or CLA, sets out the terms on which a Contributor hands work to a project. This one states that Anthropic must have a signed CLA on file from each Contributor. The reason given is to clarify the intellectual property license that comes with Contributions from any person or entity. According to the agreement, it exists for the Contributor's protection as well as that of Anthropic and its users, and signing it leaves unchanged the Contributor's rights to use their own Contributions for any other purpose.

The terms reach forward in time, applying to Contributions both "present and future." Anthropic makes a commitment in return: it shall not use Contributions in a way that is contrary to the public benefit, or in a way inconsistent with its bylaws. The bylaws that count are those in effect at the time of the Contribution.

What the Contributor gives is a license, granted to Anthropic and to recipients of software that Anthropic distributes. Apart from that license, the Contributor reserves all right, title, and interest in and to their Contributions.

The repository's README describes the project as a reference implementation that is not actively maintained or monitored and is not accepting contributions.